**Effort inputs and `scan_agents` in the Claude Security GitHub Action**

The Claude Security GitHub Action has three effort inputs. `scan_effort` is the scan's tier: `low`, `medium` or `high`, defaulting to `medium`. `change_scan_effort` is `low` by default; `high` searches pull requests harder, overrides `scan_effort` there and costs more. `model_effort` is the lead session's effort: `low`, `medium`, `high`, `xhigh` or `max`, defaulting to `high`. Separately, `scan_agents` sets how many scan agents may run at once, a whole number from 1 to 256 with a default of 8.

```yaml
        with:
          scan_effort: medium
          change_scan_effort: low
          model_effort: high
          scan_agents: 8
```